A crossword-clue generator has moved into pods on Azure Kubernetes Service (AKS), and its author wants each pod to reach the Claude API under the same Microsoft tenant that the team's other Azure workloads use. The author assumed the token file mounted in the pod was already a Microsoft login.

The file holds a different kind of token. The fitting setup is Workload Identity Federation (WIF) through Entra Workload Identity, which links a Kubernetes service account to a user-assigned managed identity. Kubernetes projects a service account token into the pod, and the cluster's OpenID Connect (OIDC) issuer signs it, not Microsoft Entra ID. Staying on the Entra-mediated path therefore takes two hops. The pod trades the projected token for an Entra-issued access token, then gives that Entra token to the Anthropic SDK, which exchanges it at `POST /v1/oauth/token` for a short-lived `sk-ant-oat01-...` access token.